An IT administrator named Grace reviews the plugins her team has installed and notices a warning beside one of them saying that a default folder is ignored. She asks the author what it means.

Claude Code shows `Default <folder>/ folder is ignored because the manifest sets "<key>"` in both `claude plugin list` and the `/plugin` interface. It appears when a plugin has a default folder such as `commands/` and its `plugin.json` also sets the key that replaces that folder. In this case Claude Code loads the paths from the manifest and skips the folder.

The author avoids the warning by setting the key to a path inside the default folder:

```json
{
  "commands": ["./commands/deploy.md"]
}
```

That value names a file within `commands/`, so no warning is produced. If the whole folder should load along with others, the author lists `"./commands/"` explicitly.